Priya runs a data engineering team that uses Claude Code through Amazon Bedrock. She assumed every action was being reviewed before it ran, including the actions of a helper agent that her team set to Sonnet 4.5 months ago for cleaning up pipeline scripts.

The review she has in mind comes from auto mode, where Claude Code by default asks Amazon Bedrock to check Claude's actions before they run. Her helper is a subagent, and subagents have an exception: in auto mode, Claude Code doesn't ask Amazon Bedrock to check subagents on Sonnet 4.5, Opus 4.1, or older models.

To get the checks for that subagent, Priya sets its `model` field to the full ID of a newer model, such as Sonnet 5. Haiku 4.5 and Opus 4.5 subagents can also be checked, but only on Claude Code v2.1.341 or later.